**Where does `/law-student:study-plan` save my plan, and what's in the file?**

The study-plan skill in Anthropic's claude-for-legal repository writes to `~/.claude/plugins/config/claude-for-legal/law-student/study-plan.yaml`. Its template opens with these fields:

```yaml
plan_type: bar  # or law-school-exam or semester
exam_date: 2026-07-28
jurisdiction: CA
exam_format: state-specific  # or NextGen / UBE
created: 2026-05-08
last_updated: 2026-05-08
weeks_to_exam: 12
hours_per_week: 25
days_per_week: 6
mode: normal  # or cram
```

The values shown are the template's sample ones. `plan_type` can be bar, law-school-exam or semester, `exam_format` can be state-specific, NextGen or UBE, and `mode` is normal or cram. Four further fields follow them: `phases`, `subjects`, `schedule` and `session_history`.